"This is a beta tunnel," shown as a banner in claude.ai, means that any leak on that research preview MCP tunnel in Claude Enterprise is answered by archiving it. Four steps run in this order:

1. An Owner revokes the Tunnels API keys.
2. An Owner removes the connectors.
3. An Owner archives the tunnel.
4. You notify your Anthropic account team.

Archiving is permanent, so the tunnel can't be restored afterward. Owner here means the Owner or Primary Owner role.